Picture an internal MCP tool that answers with a resource link, or another that returns an audio block. Neither kind of content has an equivalent in a tool result, so in Claude Managed Agents (beta) the call surfaces as an error when a self-hosted sandbox worker serves the tool as a custom tool. A tool error reported by the MCP server itself reaches the model too, in a form it can respond to: the worker posts it as an error tool result.